Showing moved work full screen in Claude is possible for one kind of content brought over from the standalone Claude Design site: slide decks. Other moved pages can't go full screen, and even a deck offers no presenter view. To present a moved deck, open it in a browser on a computer and click the play icon in the top right corner.